A part-time fundraiser at a health outreach charity has a polished proposal draft and ten minutes before her next meeting. She wants a quick, dependable way to judge whether it is ready to go out.

With Claude for Nonprofits in Claude Cowork, Claude can take a draft up to the point of sending. Before she sends it, she asks three questions:

1. **Is each claim sourced?** Every figure and claim should have a source she can check.
2. **Is each gap marked?** Wherever a figure, name, or date is missing, she looks for a bracketed placeholder.
3. **Is any fact stated that she didn't provide?** If she finds one, she asks Claude for the source.